Backups at a materials lab covered only one folder on each workstation, and a postdoc had been copying her Claude Science results into it by hand every Friday. The Claude Science desktop app can write to such a location directly. In the member's config.toml, at the top of the file and above the first line in square brackets, set:

```toml
data_dir = "<path>"
```

Conversations, artifacts, and workspaces are then kept in that managed location, for example a new folder that the backup tooling covers. Work already on the computer is not carried over: it stays in the old folder, and Claude Science no longer shows it. On macOS, keep the data folder inside the member's home folder.

The standalone app is closed, with access ended December 16, 2026 (January 8, 2027 for Enterprise). Claude Science is now in Claude.